After a patent attorney screens a client's unreleased drone design, a colleague suggests dropping a short recap of it into the firm's general newsletter. The attorney wonders how Claude is instructed to treat such material.

The `invention-intake` skill in Anthropic's ip-legal plugin, found in the anthropics/claude-for-legal repository, calls invention content "inherently sensitive." It tells Claude not to summarize, quote, or reference that content outside privileged channels, so a recap for a non-privileged newsletter falls outside what it allows.

The skill also notes that invention disclosures are particularly common candidates for **clean-team** or **heightened** confidentiality when a matter is opened. Each matter's confidentiality marking is recorded in its `matter.md`, the file holding matter-specific context and overrides, and Claude is told to respect that marking when running `/ip-legal:invention-intake`.